Removing one specific record from the ADITUS Evo event platform through an AI assistant is handled by tools whose names end in `_by_id`. An event goes with `delete_events_by_id`, an exhibitor with `delete_exhibitors_by_id` and a booth with `delete_booths_by_id`. Articles, article groups and selections have `delete_articles_by_id`, `delete_article_groups_by_id` and `delete_selections_by_id`, while `delete_access_classifications_by_id` and `delete_access_timeslots_by_id` cover access records. All eight are among the listed tools of ADITUS Evo, the MCP connector in the Claude marketplace.